**Q: I just cloned the Claude Code Migration Kit. Where do its deny rules come from, and how do I turn them on?**

The Claude Code Migration Kit (GitHub repository anthropics/code-migration-kit-with-claude-code) ships them as a template, `templates/settings.json`. Deny rules are permission entries that block agents from running certain commands inside the migration's loops. The file belongs in the repository being migrated, at `.claude/settings.json`, and the human installs it by copying it there:

```
cp templates/settings.json <target repo>/.claude/settings.json
```

The kit's notes are blunt about this step: "The install is a copy, not a suggestion." Replace `<target repo>` with the path of the codebase you are porting.